**What a message thread keeps of a file**

A message thread is a conversation that the Claude Messages API holds briefly on the server (beta, header `message-threads-2026-08-12`). Where the conversation uses a file, the thread holds that file by reference. The responsibility for availability therefore stays with the developer: every file that the threaded conversation uses has to remain available, including files introduced in early turns that later continue requests no longer resend.